A Claude Code cloud session, meaning a session that runs on cloud infrastructure, can be started from the Claude app for iOS and Android once GitHub is connected. Go to the Code tab and select a repository and a branch. Then describe the task you want Claude to do and submit it. Cloud sessions require you to be signed in with a claude.ai account.